A QA tester at an online language school files a bug after the team enlarges the "Sign up with Claude" button on its landing page. The text, logo and padding all grew, yet the thin line around the button and the keyboard focus outline look the same as before.

This is the intended design of the Claude button in Claude Platform OAuth, which is a beta service. All of its sizes follow the button's font size apart from two: the border and the focus outline. The CSS sets those in fixed pixels, while dimensions such as the corner radius are written in `em` units:

```css
border: 1px solid var(--claude-button-border);
border-radius: calc(8em / 14);
```

The border remains 1 pixel and the focus outline remains 2 pixels at any button size. The team can close the ticket and leave both values alone.